Five dollars is written as "500" when capping what a Claude Managed Agents (beta) session may spend, since the amount is in cents. Such a cap matters once an agent writes a dynamic workflow, a program that runs many agents in the background, because tokens are consumed by every agent in the run. The control to set is a session budget, whose limit applies to the session's spend with its workflow runs included.